Luis, a student building a course project on CockroachDB, has a cluster running and Claude Code open, but the two are not yet connected. He needs the exact steps.

Setting up the CockroachDB plugin for Claude Code takes two steps, in this order. First comes the install command:

```
claude plugin install cockroachdb
```

After that, Luis sets five connection environment variables, which hold the details of the cluster he wants to reach:

```
COCKROACHDB_HOST
COCKROACHDB_PORT
COCKROACHDB_USER
COCKROACHDB_PASSWORD
COCKROACHDB_DATABASE
```

These give the host, port, user, password and database. With both steps finished, he can try one of the prompts from the plugin's marketplace listing, such as "List all tables in my database and describe their schemas".